**Our Claude API account has ZDR, so anything we build on Managed Agents inherits it, doesn't it?**

It doesn't. Claude Managed Agents, a beta feature that uses the beta header `managed-agents-2026-04-01`, is not eligible for zero data retention (ZDR). Its sessions are stateful resources, and their transcripts persist until you delete them.

There is one exception: self-hosted Managed Agents under Legacy ZDR. Self-hosted Managed Agents means running the whole service on your own infrastructure, with access requested through your Anthropic account team. Don't confuse it with a self-hosted sandbox, where you run only the workspace for tools and code. Choosing between a self-hosted sandbox and a cloud environment doesn't change how long Managed Agents keeps conversation history.